`expires_at` is a field on each API key that the Claude Admin API returns. It gives the key's expiry and is `null` for a key without an expiration. Auditing it for every key is recommended, along with monitoring key usage and rotating keys periodically. A further recommendation is to give workspaces and API keys meaningful names and descriptions.